A newsroom's editing assistant, built on Claude, already handles headlines, style checks and photo captions through separate instruction packages. A developer has written another for fact boxes and tested it in an empty setup, where it worked well. He asks whether that is enough to go live.

It covers half of the testing step for Agent Skills, the directories with a `SKILL.md` file that these packages are. Before production approval, a Skill should be evaluated in isolation, meaning the Skill alone, and also alongside existing Skills, which is called coexistence testing.

The reviewer verifies three things: triggering accuracy (activating for the right queries only), output quality, and absence of regressions across the active Skill set. The developer therefore needs a second run with the headline, style and caption Skills loaded, confirming that they still perform as before.